Staff at a logistics company cannot tell which hints in Claude Code's spinner line come from their platform group and which are built in, because both begin with `Tip`.

The `label` field of `spinnerTipsOverride` changes the prefix on the custom ones. It holds up to 40 characters and defaults to `Tip`, the same prefix the built-in tips carry. Claude Code shows it before tips that come from user settings, the `--settings` flag, and managed settings, and it requires v2.1.247 or later. The platform group can deploy this in managed settings:

```json
{
  "spinnerTipsOverride": {
    "label": "Platform tip",
    "tips": ["Use the staging bucket for test uploads"]
  }
}
```

The spinner then reads `Platform tip: Use the staging bucket for test uploads`. Tips from project and local settings always use `Tip`.